Before rolling Claude Code out to several hundred engineers, a site reliability engineer wants to see how the company's new gateway holds up under heavy traffic. His first idea is a script that fires real prompts through it, but every one of them would be forwarded to Amazon Bedrock.

The deployment is Claude apps gateway on AWS: a container on ECS Fargate or EKS behind an internal Application Load Balancer, with Amazon RDS for PostgreSQL holding session state and an IAM role used to reach Claude models on Bedrock. Claude apps gateway has a load-test mode made for this job. It is for load testing a gateway without calling a model provider, so he can put the gateway under load without the test sending requests on to Bedrock.